A physics teacher who codes on weekends is building a study helper, and he has started a hand-written table of ambiguous words. He worries that "quantum" might be read as physics, computing, or just "very small". Claude on Google Cloud's Vertex AI addresses this in two of its processing stages. During embedding, each token (a small chunk of the input text, such as a word) becomes an embedding, a long list of numbers like -0.34 and 0.87 that represents all possible meanings of that word. It works like a number-based definition. During contextualization, each embedding is adjusted based on its neighbors, which highlights the meaning that makes most sense in context. When a student asks "What is quantum computing?", the surrounding words clarify which sense of "quantum" is intended.